`CLAUDE_GATEWAY_KEY_EXCHANGES` is set on a Claude apps gateway host and requires Claude Code v2.1.348 or later. Its value is a colon-separated list of TLS key exchanges that the gateway offers when it connects out, with the preferred one first. A server that accepts none of the listed exchanges refuses the connection, and an unknown name stops the gateway from starting. Postgres connections use the list only with `sslmode=verify-ca` or `sslmode=verify-full`.

```bash
export CLAUDE_GATEWAY_KEY_EXCHANGES="X25519MLKEM768:P-384:P-256:X25519"
```